Eight months after her design-review Skill folder was accepted for listing with Anthropic, Lucia has moved on to other projects and has not opened it since. She regards acceptance as a test passed once. The Anthropic Software Directory Terms treat it as a continuing duty. When Anthropic elects to include software in one or more Directories (its directories, repositories, surfaces, and similar offerings), the submitter agrees to continue implementing and maintaining quality and security standards consistent with Anthropic's Software Directory Policy. That policy may be updated from time to time, so the standard Lucia met at acceptance may differ from the one that applies later. Under the terms she also acknowledged that failing to maintain these standards may result in removal from some or all Directories. Keeping her Skill folder listed calls for upkeep measured against the policy as updated.